**Remove an attached file from a Managed Agents session, Go SDK. Which ID goes where?**

The resource ID is the positional argument, and the session ID goes into the params struct as `SessionID`. A resource is the object that `client.Beta.Sessions.Resources.Add` returned when the file was attached, and its ID starts with `sesrsc_`. The beta detach call in the Anthropic Go SDK looks like this:

```go
if _, err := client.Beta.Sessions.Resources.Delete(ctx, resource.ID, anthropic.BetaSessionResourceDeleteParams{
    SessionID: session.ID,
}); err != nil {
    panic(err)
}
```

The order is easy to get backwards, since the sibling methods `Resources.Add` and `Resources.List` take `session.ID` right after `ctx`. `Resources.Delete` puts `resource.ID` in that position and reads the session from `anthropic.BetaSessionResourceDeleteParams`.